**`defaultToNo` in `canUseTool` (TypeScript Agent SDK)**

`defaultToNo` is an optional boolean that the TypeScript Agent SDK passes to the `canUseTool` permission callback. When it is `true`, a single stray keystroke must not approve the request. The application should open its prompt on the decline option, should not pre-select approve, and should offer no one-key approve shortcut. It requires Agent SDK v0.3.268 or later.

```typescript
defaultToNo?: boolean;
```